A CTO at a small software company likes the idea of automated incident diagnosis but worries that an assistant might revert production on its own guess at 3 a.m.

The Claude Tag on-call workflow keeps that decision with a person. Claude proposes a fix in the alert's thread and runs a rollback only after the on-call engineer approves it there. The team's standing instruction should say that Claude waits for this approval. Once it arrives, Claude runs the rollback step from the team's runbook through the channel's deploy connection and then confirms the recovery. Whether Claude can execute that step itself depends on the access and permissions the admin has given it in the channel's tool connection; those permissions decide whether it runs the step or writes it out for a person to run.